**Per-test write-up format in the claude-for-legal worker-classification skill**

The worker-classification skill in Anthropic's claude-for-legal repository gives Claude a fixed layout for each legal test it applies to a proposed engagement. UI below means unemployment insurance and IC means independent contractor:

```
Test: [name of test, per research]
Purpose: [what this test governs — federal tax / state wage-hour / UI / etc.]
Source: [pinpoint cite to statute/regulation/case]
Currency: [verified as of date]

| Factor / prong | Intake facts | Signal / pass-fail |
```

After the table comes the test's structure (multi-factor balancing, conjunctive, or hybrid), stated from research rather than memory. The block ends with a result: Employee-leaning, IC-leaning, Fails prong X, or Uncertain because of a contested prong.